**Trusting a zero in eval output for a Claude application**

Trusting a zero is the mistake of accepting an implausible eval value as a measurement. Typical signs in a Claude application's eval output are a `cost_usd` of `$0.00`, a `latency_s` of `0.0`, an empty `usage`, or a metric that is a flat constant across all cases. These are almost never real. They usually come from a field-name mismatch, a silent lookup failure, or a default that papered over an exception. A zero in a column that should never be zero is a bug in the runner, the code that executes the app on each input.